**SVG Logo & Icon Maker: what the plugin produces and what it contains**

SVG Logo & Icon Maker is a plugin in the Claude marketplace on claude.com, listed at https://claude.com/marketplace/plugins/svg-logo-icon-maker. Its purpose is to deliver a logo, icon, badge or label as a finished file in one of three formats: PNG, PDF or EPS.

The work passes through SVG (Scalable Vector Graphics), an image format in which the picture is described as code. According to the listing, there are two ways to arrive at that SVG. Claude can draw the graphic itself, or it can take an SVG that the user already has. From either starting point, Claude exports the graphic at the size the user needs. The user also receives the SVG code, so that the design can be changed later. A request therefore yields two things, the exported file and the editable code behind it.

Under the heading "What's included", the listing names two components:

- **Pagespool for Inkscape**, which connects to api.pagespool.com.
- **svg-export**, which concerns SVGs that have to become PNG, PDF or EPS files.

The marketplace page carries an "Add to Claude" link, which opens in a new tab.